**Q: To remove a project document through the Claude Compliance API, do I just send DELETE to the same path I use to read it?**

Yes. The "Delete project document" endpoint uses the same path as the call that fetches a document's content, with the `DELETE` method in place of `GET`:

```
DELETE /v1/compliance/apps/projects/documents/{document_id}
```

Its stated function is to delete a project document for compliance purposes. Put the identifier of the document you want removed in `{document_id}`. The response is a `DocumentDeleteResponse` object, in which `type` is the constant string `"claude_project_document_deleted"` confirming the deletion and `claude_project_document_id` is the ID of the document that was deleted.